**Detecting an interrupted turn from the last block's text**

Checking a final `thinking` block for `This part of the response was interrupted before it finished.` works differently across display modes on Claude Sonnet 5.6. An exact comparison succeeds under `"summarized"` and under `"updates"`, the value that needs the `thinking-display-updates-2026-08-18` beta. Under `"titles"` a newline trails the sentence. Under the default, `"omitted"`, there is no text to compare. The block is the placeholder progress update that can close an early-stopped Claude API response when Resumable Messages is off.